**The 30-second limit on a browser pause**

Thirty seconds is the longest pause that one call can request in the browser toolset of the Claude Messages API, and 0 is the lower bound. The length is a number of seconds placed in the `duration` field, so the maximum pause has this input:

```json
{ "duration": 30 }
```

This object is typed `BrowserWaitInput`, and the action it belongs to is `wait`.